Eight tools in one presentation plugin for Claude are named for operations on slide tables, and each begins with `createSdkPresentationSlideTable`. Two suffixes refer to columns (`Insertcolumns`, `Deletecolumns`), two to rows (`Insertrows`, `Deleterows`), two to cell text (`Editcelltext`, `Setcelltext`) and two to merging (`Mergecells`, `Unmergecells`). A complete name joins prefix and suffix, as in `createSdkPresentationSlideTableMergecells`. The plugin that lists them in the Claude marketplace is Zoho Show.